**No MDM here. Can I point Claude Code at our gateway myself?**

*Small team, no managed settings on our laptops. Could we just commit the Claude apps gateway URL to the repo's settings?*

You can set it yourself, but not in the repo. On a machine with no managed settings, each developer adds two keys to their user settings file, `~/.claude/settings.json`. This requires Claude Code v2.1.295 or later.

```json
{
  "forceLoginMethod": "gateway",
  "forceLoginGatewayUrl": "https://claude-gateway.internal.example.com"
}
```

Running `/login` then opens the **Cloud gateway** screen on that address, and you press Enter to connect. The first-connect TLS fingerprint prompt still appears. Claude Code doesn't read these keys from a project's `.claude/settings.json` or `.claude/settings.local.json`. It also ignores a gateway named in user settings once an administrator's managed settings reach the machine.